Nearly every client that Dmitri's Working Group talks to has adopted its optional Model Context Protocol (MCP) feature, and he wants it to become a standard part of the protocol, with one awkward default corrected along the way. The extension is still in Beta.

SEP-3392, the MCP Extension Lifecycle created 2026-09-25, calls this promotion to Core. It takes a Standards Track SEP, reviewed like any other, and the proposal MAY come from a Beta or a Stable extension, so Dmitri's group does not have to reach Stable first. The SEP MUST cite the extension's repository and location.

His correction is allowed, because the core behavior MAY differ from the extension. The SEP MUST define those differences, so that each protocol revision has one defined behavior.